# Sorting seven event types: which can seed a Managed Agents session

A Claude Managed Agents session (beta) can receive events at the moment of creation through `initial_events`. Only two event types qualify, and the reasons for the exclusions make the rule easy to remember.

**Accepted**

- `user.message` can appear many times, within the cap of 50 events for the list.
- `user.define_outcome` can appear once. A second one draws a 400 status, and so does one that lacks a `rubric`. The conditions for accepting it are the same as for sending it to a session that already exists.

**Refused because nothing has happened yet**

An agent turn is the agent's stretch of work within the session, and none exists while the session is being created.

- `user.tool_confirmation`, `user.tool_result` and `user.custom_tool_result` are responses to an agent turn. With no turn, they have nothing to respond to.
- `user.interrupt` stops a turn. With no turn, it has nothing to stop.

**Refused for sessions, allowed elsewhere**

- `system.message` is accepted in the `initial_events` of a scheduled deployment, but a session's `initial_events` don't take it.

**Applying the rules**

| Proposed list | Result |
| --- | --- |
| 12 `user.message` events | Allowed types, under the cap |
| 1 `user.message` and 1 `user.define_outcome` with a `rubric` | Allowed |
| 1 `user.message` and 2 `user.define_outcome` events | Rejected with 400 |
| 1 `system.message` and 1 `user.message` | Not accepted |
| 1 `user.message` and 1 `user.interrupt` | Not accepted |
| 51 `user.message` events | Over the maximum of 50 |